Slide 6 of Marcus's sales proposal came back from his manager with the comment "too wordy." The other slides are approved, and he is reluctant to ask an AI tool for help because he expects it to rewrite the whole presentation and disturb the company styling.

With Claude for PowerPoint, an add-in for Pro, Max, Team, and Enterprise plans, he can change that one slide alone. It makes pinpoint edits to specific slides without regenerating the entire deck. Marcus selects slide 6 and types a request such as "Simplify the text on this slide." When a second round of comments arrives, he repeats the process, because the add-in can iterate on feedback while preserving formatting and template compliance, meaning that the slides keep following the rules of the deck's template.